Model ids printed by `drop_block_probe.py` confirm which model produced a capture, the recorded Claude API requests that the script replays to test preserved thinking. They should show the target model. A thinking block minted by a model without preserved thinking carries no conversation record for the API to verify, so replaying such a capture can never show a prefix break. Models with preserved thinking are Claude Fable 5.2, Claude Mythos 5.2, Claude Fable 5.1, Claude Mythos 5.1, Opus 5.5+, Sonnet 5.5+ and Claude Haiku 5.5.